**How did the Claude Cookbook RAG guide decide whether an answer was right? String matching?**

No, it used an LLM judge, meaning a second model that grades the output. In the Claude Cookbook guide on retrieval augmented generation (RAG), published July 2, 2024, end-to-end accuracy is measured by giving the judge each generated answer along with a reference "correct answer" to compare it against. The recorded run used Claude 3.5 Sonnet as the judge. The verdict comes back as XML, in this shape:

```xml
<content>
<explanation>The Generated Answer is correct. ...</explanation>
<is_correct>true</is_correct>
</content>
```

The `<explanation>` element holds the judge's reasoning, and `<is_correct>` is either `true` or `false`.